**Trimming `tools` mid-conversation can break a slow call**

Removing a tool definition from later requests may look like a harmless way to tidy a conversation. If an earlier call to that tool was answered as still running, the Claude API responds with a 400 error, even when the call has already finished. The reason lies in the eligibility rule for async tools: the call's tool has to be a custom tool, and the request has to define it. A call to a tool that has dropped out of the request doesn't qualify.